**Claude Cowork for call preparation**

Claude Cowork can help a user prepare for a major call. It does this by pulling context from four places: the user's calendar, Slack, email and past meeting notes. Call preparation is an example of the complete, multi-step work that Claude Cowork lets a user delegate to Claude, because the background for the call comes from several different sources.